Marcus, a help-desk technician, built a skill around a Windows batch file. It ran fine from his folder, but the copy saved in Claude Desktop stopped working. He asked his administrator to put this one skill on an exception list.

The likely cause is skill scanning in Claude Desktop on third-party (3P). After a **Pass** or **Caution** result, the app changes characters in text files, for instance by converting Windows line endings to Unix ones and replacing curly quotes. These changes can break a skill or plugin that has a Windows batch file, a signed or hashed file, or a reference to a file name containing a curly quote. No exception list exists: administrators can't exempt a skill or plugin from the changes. The administrator can instead review the files and deliver the skill in a plugin from the organization's marketplace or organization plugins directory, whose files aren't changed.